Priya runs a small platform team and has been asked by her director to find a session that explains how to keep AI spending in check on Azure. She wants something technical, with people from both the model maker and the cloud provider, and she needs a date to put on the team calendar.

Anthropic listed a webinar that fits: "Claude in Microsoft Foundry: control the cost, prove the value," scheduled for November 12, 2026, from 10:00 to 11:00 AM PT. It is described as a technical session. The featured speakers come from both companies: Amanda Wong of Applied AI at Anthropic; Aurora Santiago-Moore, Director of Worldwide Business Strategy, Azure Digital & Application Innovation at Microsoft; and Alex Vieira, Applied AI Global Black Belt at Microsoft. Priya blocks the hour from 10:00 to 11:00 AM Pacific on November 12.